A retailer's automation engineer runs an agent that updates prices in a point-of-sale application. Each turn resends long instructions and a growing history, and he wants that repeated input served from cache.

Prompt caching fits, and a loop using Claude's computer use tool has four `cache_control` breakpoints to spend. He places one after the system prompt and tool definitions. Up to three more go on the most recent turns, one per turn, on that turn's last `tool_result` block. Every turn, he moves these three forward.

Batch actions, where Claude issues several tool calls in a single turn, need care. Several breakpoints placed within one batch act as a single breakpoint, yet each one still counts toward the limit of four. Marking only the final `tool_result` of each turn avoids spending breakpoints that add nothing.